**Q: Strange one: my Rust program filed the Macbeth summary under Hamlet. I submitted Hamlet first in the Claude batch and took the first result. What went wrong?**

You matched by position, and the Message Batches API returns results in any order. The first line out may belong to any request that you submitted. Match on `custom_id` instead, the identifier that you set on each `BatchCreateRequest` with `.custom_id(id)`. In the Anthropic Rust SDK it comes back as `line.custom_id`:

```rust
let mut results = batches.results(&batch.id).await?;
while let Some(line) = results.try_next().await? {
    let id = line.custom_id;
    println!("result for {id}");
}
```

If Hamlet went in as "request-1" and Macbeth as "request-2", file each summary under the play whose ID appears on the line, whichever arrives first.